**Dropping Claude Code's bundled skills while keeping your own**

A team may want Claude Code to load only the skills from its installed plugins, `.claude/skills/`, and `.claude/commands/`, without the bundled skills and bundled workflows. One Boolean does this and leaves those three sources alone. It also takes built-in commands like `/init` out of the model's view, although a person can keep typing them. Bundled skills load unless you set it, in a user, project, local, or managed file. The key is `disableBundledSkills`.

```json
{
  "disableBundledSkills": true
}
```